**Publishing changes when each request has its own server instance**

One server instance per request is how `createMcpHandler` works in v2 of the MCP TypeScript SDK (`@modelcontextprotocol/server`). For that reason, an HTTP server mounted this way does not announce changed tools or resources through its registration handles, the values returned by `registerTool`, `registerResource`, and `registerPrompt`. The change goes out through the handler that `createMcpHandler(createServer)` returned. Changed tools are published with `handler.notify.toolsChanged()`, and changed resources with `handler.notify.resourcesChanged()`. Anthropic's mcp-builder skill adds a condition in its Node/TypeScript SDK v2 guide: a notification should be sent only upon an actual change in the server's capabilities.